**dpa-review loads prior context**

The `dpa-review` skill in Anthropic's privacy-legal plugin tells Claude to scan the outputs folder for earlier work on the same counterparty or processing activity before reviewing a Data Processing Agreement (DPA). The folder's path is given in the `## Outputs` section of the plugin's CLAUDE.md. Three kinds of output matter: `use-case-triage` results, whose risk rating and conditions the review should honor or explicitly depart from; `pia-generation` outputs, since a privacy impact assessment may have flagged risk mitigations the DPA needs to implement; and earlier `dpa-review` outputs for that counterparty.